**Deny Spend Limit Increase Request: behavior on already resolved requests**

The Claude API's Deny Spend Limit Increase Request endpoint (`POST /v1/organizations/spend_limit_increase_requests/{spend_limit_increase_request_id}/deny`) is meant for pending requests, and it treats the two resolved statuses differently. On a request whose status is `denied`, it is idempotent: sending the denial a second time leaves the request denied. On a request whose status is `approved`, the call fails with HTTP 400, so a denial cannot be used to overturn an approval.